**Q: I'm new to evaluating AI vendors for our firm. Is Claude something our staff just open and use, or something our engineers have to build on?**

A: It can be either. Anthropic's guide "Claude for the financial industry" says Claude comes in two forms. The first is the set of products that teams use directly: Claude Chat, Claude Cowork, Claude Code and the Microsoft 365 add-ins. The second is the Claude Platform, which is meant for firms building and running their own applications and agents. An analyst working in Claude Chat or in the Excel add-in is using the first form, while an engineering team embedding Claude in an internal system is using the second.